A developer building a planning assistant may want the screen to report what Claude is doing before the answer begins. The Claude Messages API can send short lines of that kind during the thinking phase, each one describing the current piece of work, and the app can display them as live progress through a long stretch of reasoning. These lines are called thinking titles. They are a beta feature that needs a streamed request, `thinking.display` set to `"titles"`, and the beta `thinking-display-titles-2026-12-01`.